**Questions and answers: Claude Code settings that are written correctly but have no effect**

*I set `"enableWorkflows": true`. Why are dynamic workflows still off?*
That key is the personal switch for dynamic workflows, the multi-agent workflows Claude writes, and it ranks below the controls that block them. `disableWorkflows` and your organization's workflows policy both take precedence. As long as any source turns workflows off, your `true` can't restore them.

*Where did the **Dynamic workflows** row in `/config` go?*
The row edits `enableWorkflows` in your user settings, writing the key when you depart from your plan's default and removing it when you return. Claude Code hides the row while some other source sets `enableWorkflows`, or while some other source sets `disableWorkflows` to `true`.

*My `statusLine` is valid. Why doesn't it show?*
Claude Code may have narrowed it to managed settings, the ones your organization deploys, for example because `allowManagedHooksOnly` is set. In that state your value is skipped and no warning appears. With no managed `statusLine`, the status line is disabled. The `fileSuggestion` key is treated the same way, except that without a managed value, `@` autocomplete reverts to the built-in file suggestion.

*My Agent SDK app passes `httpHookAllowedEnvVars`, but nothing is restricted. Why?*
This key lists the environment variables that HTTP hooks may put into request headers. Check which option carries it. A list with entries is ignored in the SDK's `managedSettings` option, and the SDK's `settings` option is the place to pass it.